**Worked example: a Zoom Video SDK join that fails**

Suppose a developer reports that a Zoom Video SDK app cannot join a session. The steps below apply the Video SDK forum-questions checklist from the Zoom plugin in Anthropic's knowledge-work-plugins repository.

**Step 1: take stock of the inputs.** The checklist asks early which values are on hand. They are `sdkKey`, `sdkSecret`, `topic`, `userName`, `password` and the signature, with `sdkSecret` restricted to the server. The developer has all six.

**Step 2: find where the signature is made.** The developer says the client builds it from `sdkSecret`. That violates the plugin's rule for signatures, an area it flags as a common failure point: generation happens server-side, and the secret is never shipped to clients. Signature generation moves to the server.

**Step 3: check time.** For failed joins specifically, the checklist says to confirm two things, signature expiry and clock skew. The developer verifies both.

**Step 4: read the call sequence.** Out-of-order API calls are a very common bug according to the checklist, so the code is worth inspecting as well. The developer shares this:

```js
client = ZoomVideo.createClient()
stream = client.getMediaStream()
await client.init(...)
await client.join(...)
await stream.startAudio()
```

The stream is requested too soon. The required sequence is create, init, join, get the stream, then start media:

```js
client = ZoomVideo.createClient()
await client.init(...)
await client.join(...)
stream = client.getMediaStream()
await stream.startAudio()
```

An app that sends video uses `await stream.startVideo()` at that same final step.